**Help Improve Claude on a mobile device**

"Help Improve Claude" can be switched from a mobile device by users of consumer plans such as Claude Free, Pro and Max. This is the model improvement setting, which controls whether Anthropic may use the account's data to improve Claude. The mobile steps are:

1. Select your name from the settings menu.
2. Select Settings.
3. Select Privacy.
4. Click the button under "Help Improve Claude" to toggle it off or on.